`environment_not_found` is an error code in the beta Environments API of the Claude platform, and it carries HTTP status 404. Its meaning is that `settings.environment_id` names no Environment within the organization's reach. The error's `details` field uses the type `BetaEnvironmentNotFoundErrorDetails`, which repeats the same code.

```
error_code: "environment_not_found"
```